Hiding the meeting info in a Zoom meeting embedded with Component View takes an empty array. The same option otherwise names the details to display, which in the Zoom plugin's example are 'topic', 'host', 'mn', 'pwd', 'telPwd', 'invite', 'participant', 'dc' and 'enctype'. In the Zoom Meeting SDK this option is `meetingInfo`, a key of the `customize` object passed to `client.init()`.

```javascript
await client.init({
  zoomAppRoot: document.getElementById('meetingSDKElement'),
  customize: {
    // Hide meeting info
    meetingInfo: []
  }
});
```